# Worked example: a system prompt and a client tool in a Claude API Message Batch (beta)

A developer wants one request in a beta Message Batch (`POST /v1/messages/batches`) to answer a market question with a stock price tool that the developer runs. The request's `params` look like this, with `MODEL_ID` as a placeholder for the model's ID:

```json
{
  "model": "MODEL_ID",
  "max_tokens": 1024,
  "system": "You are a concise market data assistant.",
  "messages": [{"role": "user", "content": "What's the S&P 500 at today?"}],
  "tools": [
    {
      "name": "get_stock_price",
      "description": "Get the current stock price for a given ticker symbol.",
      "input_schema": {
        "type": "object",
        "properties": {"ticker": {"type": "string"}},
        "required": ["ticker"]
      }
    }
  ]
}
```

The role goes in `system`, which sits at the top level of `params` and accepts a string or an array of text blocks. A system prompt gives Claude context and instructions, such as a goal or role.

The tool definition has three parts. `name` identifies the tool, `description` is optional but strongly recommended, and `input_schema` is a JSON schema for the `input` that the model produces in `tool_use` blocks.

Because this is a client tool, the response may contain a `tool_use` block whose `input` is `{"ticker": "^GSPC"}`. The developer runs the tool with that input and can optionally send the price back in a `tool_result` block. Server tools, such as the web search tool, each have their own behavior. Adding `tool_choice` would control whether the model uses a specific tool, uses any available tool, decides by itself, or uses none.

Three more optional fields fit in the same object: `mcp_servers` lists up to 20 MCP servers to use in the request, `metadata` describes metadata about the request, and `output_config` configures the model's output, such as its format.